**Q: I assume the policy-starter skill in claude-for-legal pulls from American bar guidance no matter where you are. Correct?**

That assumption is wrong. The skill, part of Anthropic's ai-governance-legal plugin, tells Claude to run web searches for the most recent published model AI policies and guidance before drafting, and to derive which ones to use from the `## Regulatory footprint` in the practice profile. The practice profile is the team's configuration file at `~/.claude/plugins/config/claude-for-legal/ai-governance-legal/CLAUDE.md`. The instruction reads: "Don't hardcode US sources for a global user." If the footprint is empty or still says `[PLACEHOLDER]`, Claude is to ask which jurisdiction or jurisdictions the organization operates in, so that the draft follows model policies matching that regulatory environment.